Each language's package manager has its own route to the beta Claude Platform on AWS client. A Go module runs `go get github.com/anthropics/anthropic-sdk-go/v2/aws`. A Rust crate runs `cargo add anthropic --features aws` along with `cargo add tokio --features macros,rt-multi-thread`. Ruby uses `gem install anthropic aws-sdk-core`, and PHP uses `composer require anthropic-ai/sdk aws/aws-sdk-php`. For C# the command is `dotnet add package Anthropic.Aws`, and for TypeScript it is `npm install @anthropic-ai/aws-sdk`.